Trailing whitespace is the last thing to fix when a refused Claude output goes back for a fallback model to continue, and only if the final block is `text`. Two removals come first: client `tool_use` blocks lacking a `tool_result`, then any `fallback` block from an earlier server-side fallback, which may stay if the retry sends the `server-side-fallback` beta it needs. No refusal explanation has to be cut out. When a fallback credit token (beta) can continue the response, that text is in `stop_details.explanation`, not in `content`.